A systems integrator is writing a shell script to pull the roles defined for a client's Claude organization. His first draft puts the company's name in the URL, and he wonders what really belongs in that slot.

For the List Compliance Roles endpoint of the Claude Compliance API, the answer is the organization's UUID. The path is `GET /v1/compliance/organizations/{org_uuid}/roles`, and `org_uuid`, a string, is its only path parameter. It identifies the organization whose roles are listed. He stores the UUID in a variable and lets the shell place it in the path:

```bash
curl https://api.anthropic.com/v1/compliance/organizations/$ORG_UUID/roles \
    -H 'anthropic-version: 2026-10-21' \
    -H "Authorization: Bearer $ANTHROPIC_COMPLIANCE_API_KEY"
```

The endpoint's other inputs, `limit` and `page`, are optional query parameters and do not go in the path.